**Memory store contents under AWS IAM**

A memory store on Claude Platform on AWS contains individual memories along with a history of memory versions. AWS IAM has no separate actions for those inner items. Access to them is folded into two store-level actions in the `aws-external-anthropic` namespace, one for reading and one for writing.

The reading action is `GetMemoryStore`. It authorizes `GET /v1/memory_stores/{id}`, the listings at `/memories` and `/memory_versions` beneath that path, and the single-item reads at `/memories/{id}` and `/memory_versions/{id}`. `ListMemoryStores` is much narrower and authorizes `GET /v1/memory_stores` alone. A principal holding only the list action can enumerate stores but cannot list the memories inside one.

Because its name begins with `Get`, `GetMemoryStore` falls under the `Get*` wildcard in three managed policies: `AnthropicReadOnlyAccess`, `AnthropicInferenceAccess` and `AnthropicLimitedAccess`. A role given `AnthropicInferenceAccess` can consequently read store metadata, each memory and the version history.

The writing action is `UpdateMemoryStore`, and it spans five routes:

```text
POST   /v1/memory_stores/{id}
POST   /v1/memory_stores/{id}/memories
POST   /v1/memory_stores/{id}/memories/{id}
DELETE /v1/memory_stores/{id}/memories/{id}
POST   /v1/memory_stores/{id}/memory_versions/{id}/redact
```

In order, these update the store, create a memory, update a memory, delete a memory and redact a version. IAM wildcards match the action name and ignore the HTTP method. A deny on `aws-external-anthropic:Create*` still permits adding a memory to an existing store, and a deny on `aws-external-anthropic:Delete*` still permits removing a memory or redacting a version.